**Proving that a Claude Code mod respects its greeting setting**

Dev has a small Claude Code mod, plugin code whose hooks handle events. Its manifest declares `greeting` in `userConfig`, the mod's configuration values, and `/hello` replies with that word. He checks it by changing the setting, opening a session and typing the command.

A TypeScript test run with `claude plugin test` does this with no session, sign-in or network:

```typescript
import { expect, test } from 'claude-code/testing'

test('greets with the configured word', { options: { greeting: 'yo' }, timeoutMs: 10000 }, async ($, on) => {
  const answer = await $.command.run({ command: 'hello', args: '' })
  expect(answer.text).toBe('yo')
})
```

`options` sets `greeting` to `yo`, and `timeoutMs` allows 10 seconds. The mod loads at the first call on `$`, here `$.command.run`, so its `register` function receives `{ greeting: 'yo' }` together with the manifest's other defaults.